**When should a Claude Fable 5.1 agent compact?**

Compacting a conversation early, to cut what each request costs, is not always the better choice on Claude Fable 5.1. It may strike the wrong balance between cost and intelligence, so trying later compaction points is worthwhile. The number to weigh is what it costs to read tokens from the prompt cache: 2.5 percent of the model's input price, or $0.25 USD for each million tokens. That is the Claude API's cache read rate for Claude Fable 5.1, and other models have their own rates.